Two support tickets need summaries from Claude, and the PHP application would rather hand both over at once than send them separately. The Message Batches API covers this: several message requests travel in a single submission. In the Claude PHP SDK, each request becomes an array with its own ID and parameters, and the list goes to `$client->messages->batches->create()` as `requests:`.

```php
$batch = $client->messages->batches->create(requests: [
    ['customID' => 'ticket-1', 'params' => ['model' => 'claude-opus-5-6', 'maxTokens' => 1024, 'messages' => [...]]],
    ['customID' => 'ticket-2', 'params' => [...]],
]);
```